A wholesale bakery's ordering assistant gets poor cache hits, and the first ticket filed proposes adding more markers. A look at the code shows the delivery date in the opening instructions, functions that differ by customer tier, and a nightly order summary built with its own prompt.

In Claude API prompt caching, `cache_control` breakpoints only mark where a cached prefix ends; a changed byte earlier in the prompt invalidates them regardless. Three architectural decisions matter more than placement and should be fixed first:

1. Freeze the system prompt, and move the date into `messages`.
2. Hold tools and model steady through a conversation, with tools sorted by name.
3. Have forks such as the summary call copy the parent's `system`, `tools` and `model` verbatim, then append their own content.

After that, breakpoints go at the boundaries between stable and changing content, up to 4 per request.